Deciding what to restock goes far better as a regular rhythm than as a fire drill, according to Anthropic's instructions for its small-business plugin. To build that rhythm, Claude offers to put a repeating block on the owner's calendar for the restock decision. The offer depends on Google Calendar being connected, and it comes from the plugin's inventory-planner skill, which plans reorders from sales history and stock on hand.